**Q: Money's tight, so my eval loop for a Claude app quietly skips some cases whenever a round looks expensive. Harmless, surely?**

It isn't. The default in a hill-climb loop is that every round runs the same set of cases, and the set is never silently subsetted to fit a budget.

To spend less, choose a lever openly while planning. You can run fewer rounds, use fewer reps (repeat runs per case), or switch to a cheaper judge model if the eval is model-graded. A fourth option is trimming to the discriminating cases, the top K by cross-rep variance in the baseline, with a full-set confirmation on baseline and winner at the end. Whichever lever you pick, the same-set default still holds inside the loop.